**Looking up a single unit of work in a self-hosted environment**

When a developer knows the ID of a self-hosted environment and the ID of one work item in it, the Claude API can return that item's details. The two IDs go into the URL as string path parameters, the environment first (`environment_id`) and the item second (`work_id`), giving `GET /v1/environments/{environment_id}/work/{work_id}`. This beta operation is named Get Work Item.